**Q: I administer Claude for our company. Can I provide our in-house desktop extension to staff and restrict what else they add?**

On Team and Enterprise plans, yes. Desktop extensions are MCP Bundles (`.mcpb`), which package a local MCP server for installation in Claude Desktop, and Team and Enterprise organizations have controls for managing them. Those controls include uploads, the allowlist, and device keys.

With them you can upload an extension for your organization, which covers your in-house bundle. You can also limit which extensions members install, which covers the restriction you want.